**AI-nization at Rakuten as a model of enterprise change**

"AI-nization" is the name that Rakuten, a Japanese technology company active in e-commerce, travel, fintech, digital content and communications, gives to its strategy of weaving AI throughout its business operations. Anthropic's case study of Rakuten's work with Claude Code argues that this strategy offers other enterprises a blueprint for transformation.

The argument starts from access. Thousands of Rakuten employees are given AI that can write code autonomously and that significantly augments what engineers can do. By that route, the case study says, Rakuten is creating an organization in which technical barriers no longer limit innovation.

Three consequences follow in Anthropic's telling. Complex technical challenges become manageable. People who are not engineers can contribute to development. Features for customers ship in days instead of months. These are the case study's summary claims about the approach; the measured figure it reports is a drop in average time to market for new features from 24 working days to 5 days.

The case study also ties the effort to a purpose and to a set of principles. It describes Rakuten's AI journey with Claude Code as built on values held in common by Rakuten and Anthropic, namely developing AI that is helpful, honest and harmless. The goal it states for that journey is to transform, responsibly, the way software is created and delivered to customers.